# Postmortem: an App Service release that could not reach Claude

This illustrative review covers an Azure App Service app that authenticates to the Claude API through Workload Identity Federation, exchanging its managed identity's Microsoft Entra token for an Anthropic access token.

**Symptom.** Every exchange returned `401` `authentication_error` with the message `Authentication failed`. The response is opaque, so it named no cause.

**First finding: the token version.** The app's audience registration emitted v2.0 tokens, but the engineer running the Claude Console's **Connect workload** wizard had left the **Token issuer** selector untouched. That selector starts on v1, a default meant for tenants whose existing registrations emit v1.0 tokens. The right choice was **v2.0 (login.microsoftonline.com)**, which corresponds to the `issuer_url` `https://login.microsoftonline.com/<TENANT_ID>/v2.0`. The registered URL has to equal the token's `iss` claim exactly.

**Second finding: the accepted lifetime.** Exchanges still failed after the URL was corrected. The wizard's **Microsoft Entra** tile had created the federation issuer with `max_jwt_lifetime_seconds` at `7500`, and it shows no field for another value during creation. Managed identity tokens live up to 24 hours. An issuer left at the 1-hour default rejects such tokens with this same `401`, and `7500` seconds also falls short of 24 hours.

**Fix.** The team opened the **Issuers** tab on the Workload identity page, edited the issuer and entered `86400`. An update through the Admin API would have served equally well.

**Accepted risk.** At `86400`, an Entra token that leaks can be exchanged for longer than before. The team recorded that it would disable the federation rule if a token ever leaked.

**Process change.** The setup ticket now lists the v2.0 selection and the post-wizard issuer edit as separate steps.